The Claude Cookbook's hand-built compaction demo (published March 20, 2026) ran its Python function `demo_compact` on a short synthetic conversation about model organisms for aging research. The function replaces a conversation with a summary written by the model. In that run the conversation shrank from about 741 tokens to about 449, a 39% reduction. The notebook measured both sizes with its `count_tokens` helper:

```python
before_tokens = count_tokens(json.dumps(demo_convo))
compacted = demo_compact(client, demo_convo, MODEL)
after_tokens = count_tokens(json.dumps(compacted))
```

`demo_convo` is the synthetic message list and `MODEL` is the model set in the notebook.